Noor, founder of a hardware startup, asks the launch-your-agent skill in Claude Code for a menu of agent ideas and notices that nothing like a monthly note to her backers appears on it.

The skill's examples bank for Claude Managed Agents keeps that idea in a backlog of five that are not yet validated against an official example, and it says not to offer them in the interview menu. The five are inbox triage (bucket emails, draft replies, never send); competitive / market watch (weekly cited digest of competitor changes); support-ticket / review summarizer (cluster by root cause, top-3 fixes); research-to-brief (one question → decision-ready brief with sources); and investor update drafter (monthly metrics + notes → update draft).

The menu draws instead on the bank's seven archetypes, each of which traces to an official Anthropic cookbook, doc or blog post.